An alert at a karaoke app company should fire when someone's daily Claude Code spend passes $50. It fires for nearly everyone, because the developer compared the raw number with 50.

The Claude Code Analytics API (Admin API) expresses `estimated_cost.amount` in US cents, so an `amount` of 113 is $1.13 and dollars come from dividing by 100. `estimated_cost.currency` is always `USD`. The figure is also per model, found in each `model_breakdown` entry, so a person's total spans models and records. In Python, with `actor_records` holding one person's records for the day:

```python
cents = sum(m["estimated_cost"]["amount"]
            for r in actor_records for m in r["model_breakdown"])
over_budget = cents / 100 > 50
```

The alert text should call the amount an estimate. It won't be real-time either, since responses include only data older than 1 hour.